**Briefing: where the as-tool plan stands**

*Document.* `examples/support-desk/example-run/as-tool/plan/PLAN.md` in the anthropics/single-agent-loop-kit repository. Claude Code wrote this single loop plan from an audit dated 2026-10-09 of the example's multi-agent support app. For each agent it records a verdict drawn from `main`, `merge:<agent>`, `fold`, `as-tool` and `keep`, and backs it with a one-sentence reason, evidence and a confidence level. Measured results were removed from the plan after the run.

*Status.* The plan opens with a two-item checklist: verdicts agreed with the person (end of step 0), and main eval agreed and baseline measured (end of step 1). Both are ticked, agreed 2026-10-09. A new session resumes at the first unticked box in that list, and after that at the first unticked item in the worklist.

*Open question.* The verdicts were agreed with one matter unsettled. Diagnostics was marked `as-tool`, meaning the main agent calls it as a tool, because it reads a 900-line device log and hands back five sentences, and the main agent does not need the full log. It is the only medium-confidence verdict. Just 7 of the lines matter, and a `fetch_device_logs` that filtered by level would cut the read to a few hundred tokens. In that case the plan prefers `fold` with a better tool, and it leaves the question to the owner.

*Left in place.* Claims has the verdict `keep`. In the example an outside insurer runs that agent and requires the claim record to be the customer's own conversation with it. The `handoff_to_claims` tool and `ClaimsSession` remain, and the plan lists the claims prompt under "Not ours to edit".